An Owner opens a Claude Enterprise MCP tunnel's page after a token leak and finds no **Connect tokens** section. That gap, like a **Beta token** or a **Beta** badge on the same page, means the response starts at "Respond for a research preview tunnel". Looking for these signs comes ahead of every other check when choosing how to respond, including the check of whether more than one kind of token or other assets were exposed.